**How to build and deploy a spider with Zyte Web Data**

Zyte Web Data is a Claude Code plugin that generates Scrapy spiders, the programs that crawl a site and pull data out of it. These steps follow the usage instructions in its marketplace listing.

**1. Start the workflow.** Type `/scrape`, then a URL, then a description of what to extract. The listing gives this example:

```
/scrape https://books.toscrape.com extract book titles, prices, and ratings
```

**2. Go through the five stages.** The command walks the user through them in this order:

1. Defining the extraction schema, the typed description of the fields to collect.
2. Analyzing the website structure.
3. Creating a Scrapy project.
4. Generating page object code, which performs the extraction.
5. Assembling the spider.

**3. Take part in schema approval.** The plugin builds typed extraction schemas through an interactive approval loop, so the user has a say in the schema.

**4. Let the plugin validate its output.** Besides page objects, it generates navigation spiders, and it checks everything with automated test crawls.

**5. Deploy if recurring crawls are wanted.** A separate command sends a finished spider to Scrapy Cloud, where crawls are scheduled and monitored:

```
/scrape-deploy
```